**Did my search fail? The response ends with `stop_reason: "tool_use"`, lists a call to my order-lookup tool, and has a `server_tool_use` block with nothing after it.**

It didn't fail; it hasn't started. This pattern in a Claude API response means Claude called a server tool (one that Anthropic runs, such as `web_search`) and a client tool (one that your application runs) in the same group of parallel tool calls. The server-side loop then hands control back to you before the server tool executes, which is why the block has no result block yet.

Run your order lookup and send its output in a `tool_result` block on the next request. The API executes the pending server tool only after it receives your client tool results. Don't construct a `tool_result` for the server tool.